**Q: My side project would make maybe twenty Claude API calls a day. That should fit inside the free allowance you get when you register, right?**

No such allowance exists. The Claude API has no free tier, and registering a new account doesn't grant free credits, however small the project is. A self-serve trial isn't offered either. To get your project running, buy credits on the Billing page of the Claude Console (`platform.claude.com/spending/billing`), where the minimum purchase is $5 USD. If you happen to hold a Claude Max, Ultra, or Team plan, you can instead claim the monthly API credits included with that plan.